**How the instrument-data-to-allotrope skill reads a laboratory file**

The instrument-data-to-allotrope skill belongs to the Bio-Research plugin in Anthropic's knowledge-work-plugins GitHub repository. By its own description, it can convert any instrument data that maps to an Allotrope schema; ASM is the name it uses for that Allotrope output. Parsing has three tiers. Native parsers from the allotropy Python library give the highest fidelity and are validated against vendor-specific formats. A flexible fallback parser accepts any tabular data (CSV, Excel, TXT) and maps its columns to ASM fields. PDF extraction pulls tables out of a PDF and then applies flexible parsing.

Instruments with native parsers fall into nine categories: cell counting, UV-Vis spectrophotometry, plate readers, ELISA/immunoassay, qPCR/PCR, chromatography (HPLC, LC), electrophoresis, flow cytometry and solution analysis. Every entry gives file types and a Vendor enum value, the identifier allotropy uses for that parser. An unlisted instrument can still be converted if its data holds recognizable measurement fields, such as sample IDs, values, units and timestamps, that map to an ASM technique schema.

The skill also attempts to identify the instrument from a file's contents. A Vi-CELL BLU export is a CSV with a specific column order and the headers "Sample ID", "Viable cells (x10^6 cells/mL)" and "Viability (%)". Vi-CELL XR, with multiple export formats supported, shows "Sample", "Total cells/ml" and "Viable cells/ml". NanoDrop files carry "Sample Name", "Nucleic Acid Conc.", "A260" and "A280", plus 260/280 and 260/230 ratio columns. Plate reader files have A1-H12 well identifiers, "Plate", "Well" and "Sample" columns, and a block-based structure with metadata headers. ELISA files show standard curve data with concentrations, OD/absorbance readings and sample/blank/standard classification.